The file you receive from Claude Desktop's Developer → Export Configuration Template… tells you which format was selected. `Claude-Configuration-Templates.zip`, bundling `Claude.admx`, `en-US/Claude.adml`, and `com.anthropic.claudefordesktop.plist`, means both formats were checked. A lone `com.anthropic.claudefordesktop.plist` comes from choosing only **Profile Manifest (.plist)**. And `Claude-ADMX.zip`, with the `.admx` file and its `en-US` `.adml` file inside, is the output of selecting only **Group Policy template (ADMX)**.